Catching prompt problems before production, and revising a prompt with confidence, both require objective scores that cover many different scenarios. For a serious application built on Claude, the recommended source of such scores is systematic evaluation through an evaluation pipeline. This data-driven method is the remedy for the habit of testing a prompt once or only a few times.